Zero dropped thinking blocks can mean a clean harness, or it can mean the check never ran. For Claude API integrations on preserved-thinking models (Claude Mythos 5.2, for instance), where each `thinking` block's `signature` must match the system prompt, tools and messages before it, three requests settle the question, and a non-zero exit status signals that the check is not running. The command that sends them is `drop_block_probe.py --self-test`, part of the preserved-thinking migration workflow's Python 3 scripts.